**Why does the API reject the history I saved from the tool runner?**

*While streaming with the Anthropic Python SDK's tool runner, I saved every assistant message. When I start a new runner from that list, the Claude API refuses it. What's missing?*

The tool results are missing. The Claude API rejects a history that lacks the tool-result half of a continued tool-use turn. Such a turn has two parts: the assistant message that requests the tool, and the user message holding the matching `tool_result`.

With the beta runner, `client.beta.messages.tool_runner(...)`, the first part comes from `stream.get_final_message()` and the second from `runner.generate_tool_call_response()`. Append both, in that order. Call the second only when `stop_reason` is `tool_use` or `pause_turn`, and append its result only when it is not `None`, since a paused turn has none.